**New Agent Proxy hook is installed and tested. How do I switch over, and will sessions notice?**

Point the self-hosted Agent Proxy at the new request hook and restart it. On a VM, set the `SELF_HOSTED_AGENT_PROXY_HOOKS_DIR` environment variable to the new folder. In Kubernetes, point the pod's mount at the new ConfigMap, roll out the changed pod spec, and wait for the rollout.

Sessions can be affected if the restart drags on. When the proxy stays down longer than a runner's lease, the runner can exit and interrupt its sessions, so keep the downtime shorter than the lease.